**Why a Linux device updates Claude Desktop with `disableAutoUpdates` set**

A Linux device running Claude Desktop on third-party (3P) can move to a newer version even though `disableAutoUpdates` is `true` in managed configuration. The new version comes from `downloads.claude.ai` through `apt upgrade`, or through unattended upgrades where those are enabled, and the key doesn't govern either path. Switching to the offline package for Linux avoids adding the repository, yet one left behind by an earlier standard install still has to be removed. The cause is Anthropic's apt repository, which the standard `claude-desktop` package adds at installation.